An insurance quote assistant calls Claude through Amazon Bedrock. On a freshly built server it now crashes at startup with `ValueError`, before sending any request. The old build merely printed a warning that nobody read. The one change was upgrading the `anthropic` Python SDK from 0.x to 1.x.

The server has no AWS region configured. In 0.x, `AnthropicBedrock()` and its async counterpart `AsyncAnthropicBedrock()` warned in that situation and fell back to `us-east-1`. In 1.x both raise `ValueError` at construction, which explains why the failure comes so early.

Supplying a region resolves it. The developer can set `AWS_REGION` or `AWS_DEFAULT_REGION`, rely on a region configured for the boto3 session or `aws_profile`, or pass the argument directly:

```python
client = AnthropicBedrock(aws_region=region)
```

Here `region` holds the AWS region the deployment is meant to use.